**Design note: standardizing board prep across business units with Claude Cowork**

**Goal.** Every business unit's variance slides should arrive looking like one deck, not five.

**Base layer: the Finance plugin.** This Claude Cowork plugin covers finance and accounting workflows that run from journal entries and reconciliation through financial statements and variance analysis. Its purpose is faster audit prep, faster month-end close and clean books. Its skills, such as `/financial-statements`, are starting points and are meant to be customized.

**Standards layer: a customized skill.** After building the slides once, the owner either edits the plugin skill or saves the finished task as a new one:

```
Make what we've done in this task so far into a skill, or edit the /financial-statements skill with my feedback.
```

The resulting skill carries the three-slide structure, the materiality line (the cutoff for which variances appear) and the CFO's preferred framing. Sharing it with teammates puts all units on those same standards.

**Values layer: the project.** A Cowork project created from the board-prep folder holds the materiality threshold, the slide template and the CFO's phrasing. Because materiality sits in the project instructions, "above our threshold" resolves to the team's number month after month.

**Timing layer: a scheduled task.** Typing `/schedule` in the prompt, or opening Scheduled in the Cowork sidebar, sets up a recurring run:

```
/schedule Every Monday at 9am, if a new variance workbook is in FY26-Close/Board-prep, build the three exec slides from it and write the .pptx to that folder.
```